**`status` on a session thread**

The `status` field of a Managed Agents session thread object, in the Claude API's beta sessions endpoints, reports the thread's current execution status. A thread is an execution thread within a session. The field's type is `BetaManagedAgentsSessionThreadStatus`, and it takes one of four string values:

- `"running"`
- `"idle"`
- `"rescheduling"`
- `"terminated"`